**New to this: how do I tell Claude what columns my SQLite table has without typing them out by hand?**

Ask SQLite for them. The Python notebook "How to make SQL queries with Claude" in the Claude Cookbook runs `PRAGMA table_info(employees)` and formats the result into a schema string. In each returned row, `col[1]` is the column's name and `col[2]` is its type:

```python
schema = cursor.execute("PRAGMA table_info(employees)").fetchall()
schema_str = (
    "CREATE TABLE EMPLOYEES (\n" + "\n".join([f"{col[1]} {col[2]}" for col in schema]) + "\n)"
)
```

Each column gets its own line, so printing `schema_str` shows:

```
CREATE TABLE EMPLOYEES (
id INTEGER
name TEXT
department TEXT
salary INTEGER
)
```

That string goes into the prompt next to the question, and `cursor` is the `sqlite3` cursor for the database.